Real users shouldn't be the first to exercise an application that has just been ported to `claude-opus-5-6`. Requests that succeed on your current model can come back with a 400 error on Claude Opus 5.6 when the model ID is the only thing you changed. For Messages API code from any starting model, the closing migration step is to test in a development environment and switch production traffic only afterward.